**The compliance feed shows a credit purchase with `amount_minor_units` of 5000 and `currency` "USD". Did we just buy five thousand dollars of credit?**

No, that's $50. The `platform_prepaid_credits_purchased` activity in the Claude API's `GET /v1/compliance/activities` feed records that prepaid credits were bought for the organization, and `amount_minor_units` gives the credit granted in the smallest unit of the purchase's currency. When `currency` is "USD", that unit is cents, so 5000 means 5,000 cents. The `currency` field is an ISO 4217 code, so read it before converting rather than assuming US dollars: the amount is always expressed in the smallest unit of whichever currency the record names.